**Decision guide: how to support or label a suspected cause**

The breakdown-diagnosis skill of Anthropic's Claude for Manufacturing plugin draws on five evidence sources, ranked by value: close-out notes written on maintenance work orders, the sensor window before the failure, maintenance history, photos, and the manufacturer's manual. These questions show how the skill's rules treat a suspected cause of a breakdown.

**Does earlier maintenance work support the cause?**
Name the specific prior work order numbers. The skill's citation rule asks every candidate cause to carry the exact evidence it rests on, so that a technician can look up what was really done before. A ranking alone would have to be accepted on trust.

**Could the manual speak to it?**
Check, even though the manual ranks last of the five. The skill's `evidence-sources.md` reference describes it as a PDF in a document library that goes unopened during a breakdown, although it holds specified procedures, tolerances, and troubleshooting trees keyed to fault codes.

**Does an inferred tolerance compete with one the manufacturer states?**
Use the manufacturer's figure. According to the same reference, a stated tolerance wins over an inference every time.

**Is there no citation at all?**
Keep the candidate, but call it what it is. The reference says: "A candidate with no citation is a guess, and is labelled as one." Leaving it out would discard an experienced hunch, which the skill considers worth stating. Marking it as reasoning, as opposed to evidence, tells the technician that none of the five sources produced it.